For two quarters, a product marketer has kept a spreadsheet where she pastes customer remarks from sales calls, invents a label for each, and tallies the labels by hand. It takes days, and she would rather begin from something already set up for the job.

The `/call-summary` skill in Claude Cowork is built for this. It ships with the Sales plugin as one of its voice-of-customer skills, and it is already structured to read a batch of call transcripts and roll them up into named themes, each with counts and quotes. She adds the Sales plugin, puts the transcripts in a folder, points Cowork at it and runs `/call-summary`. If her admin manages plugins and Sales isn't available yet, she can ask Cowork for the same clustering in a plain prompt, since the workflow doesn't require the plugin.